A sports media site publishes match recaps minutes after the final whistle. Its editors have settled on Claude Opus 5.6 and want recaps written as quickly as possible, and the engineering team has not yet picked a platform.

Fast mode, which produces up to 2.5x higher output tokens per second at premium pricing, decides the question. For Claude Opus 5.6 it is offered on two platforms: Claude Models on Google Cloud (Anthropic managed) and Claude Models on Google Cloud (Google managed). It is not listed for that model on the Claude API or on Microsoft Foundry.

Both Google Cloud options support it in the Messages API, where the request sets `speed: "fast"`. If the team also wants Claude Opus 5.6 at fast speed in Managed Agents, the Anthropic managed option is the one that lists it; there, `speed: "fast"` goes on the agent's model object.